**Questions and Answers: Oversight in UST's Claude Deployments**

*What did reliability depend on in UST's fields before Claude?*
The UST case study on claude.com says that in work such as silicon validation, network operations, and claims processing, reliability and safety have historically relied on manual test scripting and specialist review. UST, a digital transformation company, is now putting Claude to work in these high-stakes engineering settings.

*Does Claude act without oversight in UST's client offerings?*
UST combines Claude with human approval steps and audit controls in each of the three industries the case study covers: healthcare with UST CarePath, telecom with UST IntelliOps, and banking with UST FinX.

*Where does a person step in for healthcare?*
UST CarePath has Claude convert scattered claims and care data into clear next steps. Human approval comes before any recommendation that is member-facing.

*What do the banking agents do?*
UST FinX builds Claude-powered agents directly into bank operations. Their three areas are intelligent case handling, servicing automation, and decision support.

*How does UST's leadership frame safety?*
Chief Executive Officer Krishna Sudheendra said that joining Claude with UST's engineering and industry expertise allows the company to bring industry-specific platforms to market. Those platforms, in Sudheendra's words, “help clients operationalize AI-led decisions safely and securely.”